Someone with a presentation to analyze can save it as a PDF and hand the file straight to Claude through the Claude API, with a question attached. Claude's PDF support then reads both the slide text and the charts. For a typical deck this is the best way in, according to a Claude Cookbook recipe dated March 3, 2024 that uses `claude-sonnet-5-5`. That recipe, titled "Working with charts, graphs, and slide decks", noted a cap of 100 pages per request across all provided documents, which Anthropic intended to raise, and cautioned about multimodal PDFs in RAG embeddings.